# Prediction exercise: a Developer with narrow IAM policies on Claude Platform on AWS

A contractor signs in to the Claude Console on Claude Platform on AWS with the **Developer** role. Their IAM policies allow few actions. Predict each outcome before reading the answer. The deciding detail is usually whether the request travels through the AWS gateway, where IAM actions are checked.

**They open Cost and Usage.**
Both are readable. Developer grants read access to usage, cost, and rate limit information, and neither page uses the gateway. **Logs**, **Spend limits**, and the **HIPAA compliance** card skip the gateway as well.

**They want higher rate limits.**
Viewing limits bypasses IAM action checks, but making the request needs Admin, and the **Request higher limits** button does go through the gateway. Setting monthly spend limits for the organization or a workspace also needs Admin, the role that grants all available pages and settings.

**They open Workspaces.**
What they can view and manage follows their IAM policies, as it would for an Admin, because the page uses the gateway for everything but spend limits. It shows per-region workspaces; creating, renaming, and archiving there come with the Admin role.

**They browse Claude Managed Agents resources.**
IAM actions govern **Sessions**, **Environments**, **Credential vaults**, **Memory stores**, and **Webhooks**. **Agents** is governed too, apart from each agent's **Observability** tab of session analytics.

**Which other pages are only partly checked?**
**Agents overview** uses the gateway just for its list of agents. **Compliance**, an Admin page, uses it just for the **Compliance API** toggle.